Yusuf, a workspace administrator, was asked to keep one file-storage service out of Slack conversations with Claude. He spent an afternoon searching the admin pages for a master toggle that stops members from using their own connected tools in channels.

That toggle doesn't exist. Claude Tag has no setting that turns personal connectors in channels off for an organization. Personal connectors are the tools members add to their own claude.ai accounts, and the **Personal connectors** tab under **Claude's access** at `claude.ai/admin-settings/claude-tag` manages what Claude holds for review before posting, not whether the feature runs.

To keep a service out of channels entirely, Yusuf has to manage the connector itself in his organization's connector settings. The thing to act on is the file-storage connector, not a Slack channel or a Claude Tag switch.